Anthropic's warehouse skill skeleton, published June 3, 2026 as an outline of its main warehouse skill for Claude, marks the semantic layer as a "REQUIRED first step". The semantic layer is a governed set of measures and dimensions that returns the same numbers as the BI tool, with joins, grain and filters baked in. The skeleton names it the "mandatory default path" for every data question. Writing raw SQL from the reference docs is the fallback, allowed only after the semantic-layer path is shown not to cover what was asked.